The Legal Builder Hub plugin (`legal-builder-hub`) is part of Anthropic's `claude-for-legal` repository on GitHub. Its job is discovering and installing community legal skills. It browses GitHub registries such as `lpm-skills`, installs skills from them, keeps installed skills updated, and surfaces related community skills inside the other legal plugins a user has. The plugin's README says it is for everyone using the other legal plugins and describes it in one line: "This is the app store."